**Video capability methods on Stream (Zoom Video SDK for Web)**

`isSupportHDVideo()`, `isSupportMultipleVideos()`, `isSupportVirtualBackground()` and `isCapturingVideo()` each return a boolean. They report support for HD video, multiple videos and virtual backgrounds, and whether video is being captured. Two more capability methods on `Stream`, the media object of the Zoom Video SDK for Web, return other types: `getVideoMaxQuality()` gives a `VideoQuality` enum value, and `getMaxRenderableVideos()` gives a number.

```typescript
const hd = stream.isSupportHDVideo();             // boolean
const maxQuality = stream.getVideoMaxQuality();   // VideoQuality
const maxCount = stream.getMaxRenderableVideos(); // number
```